The "Prompt engineering" module belongs to the Claude Academy course "Claude with Amazon Bedrock". After an opening lesson that shares the module's name, it teaches four techniques in four lessons: "Being clear and direct", "Being specific", "Structure with XML tags" and "Providing examples". The module sits between Prompt evaluations and Tool use, and it finishes with a quiz on prompt engineering.